A library-catalog agent on Claude Fable 5.2 is told "list ISBNs for every title" just after its first lookup. It then runs a second lookup, and the instruction is no longer in effect, though the patron has typed nothing.

The instruction was sent through the Claude API as a turn-scoped system message (beta `mid-conversation-system-clear-at-2026-08-21`):

```json
{"role": "system", "clear_at": "next_user_message", "content": "List ISBNs for every title."}
```

"Next user message" does not mean the next thing a person types. A user message holding only `tool_result` blocks counts, so the second lookup's result cleared the reminder. When a later step needs it again, the agent appends a fresh copy after that step's `tool_result` message and leaves the cleared copy untouched, since preserved thinking checks later reasoning against it. On Sonnet 5.5, a reminder should not be sent after every tool result.